`/ip-legal:oss-review` is the command that invokes the `oss-review` skill, the open source license compliance check in the `ip-legal` plugin of Anthropic's claude-for-legal repository. Its argument can be a file path to a manifest or SBOM (software bill of materials), a package name, a repo path, or pasted text. Passing a repo root scans all manifests.

```
/ip-legal:oss-review ~/code/my-project/package.json
/ip-legal:oss-review ~/code/my-project/requirements.txt
/ip-legal:oss-review redis
/ip-legal:oss-review ~/code/my-project  # repo root — scan all manifests
```